PR Steward is a Claude Code agent that works on the GitHub pull requests that you open. It acts in repositories where it is turned on. On those pull requests, it pushes commits that address review feedback, attempts to fix failing checks, and attempts to resolve merge conflicts. Fixing checks and resolving conflicts are things it tries to do, so a successful fix is not guaranteed.